Tomás, a backend engineer at a tutoring company, is wiring up a Linux bot to pull unprocessed audio from Zoom lessons. He is unsure which call comes first and which memory setting to pick. The Linux transcription bot guide in the partner-built Zoom plugin (anthropics/knowledge-work-plugins) gives two rules for a Zoom Meeting SDK bot. On ordering, the bot should call `StartRawRecording()` before it subscribes to audio. On memory, raw data should use heap memory mode, `ZoomSDKRawDataMemoryModeHeap`. The guide sets that mode on the initialization parameters before calling `InitSDK`:

```cpp
InitParam init_params;
init_params.strWebDomain = "https://zoom.us";
init_params.enableLogByDefault = true;
init_params.rawdataOpts.audioRawDataMemoryMode = ZoomSDKRawDataMemoryModeHeap;

SDKError err = InitSDK(init_params);
```

Tomás sets heap mode at startup, joins the lesson, calls `StartRawRecording()` and only then subscribes to the audio.